A line like `password=REPLACE_PASSWORD_HERE` is a harmless placeholder, yet traditional security tools flag it just as they would a real leaked password. Could an AI model tell the two apart? That was the experiment, and the finding was that AI could accurately separate genuine security risks from false alarms. Bence Nagy, Staff Engineer at Semgrep, gave this as the company's first breakthrough in Anthropic's case study, and the result led Semgrep to look at applying AI across its whole security platform.